Negative taxes on a loss, partial revenue from customers who join mid-quarter, and delays in hiring were all handled by a SaaS revenue model whose author left the logic unexplained or only partly explained. `MAX(Operating Income, 0)` covered the tax edge case, averaging beginning and ending customer counts covered the partial revenue, and a headcount lag referencing the prior quarter's required number covered the hiring delay. Claude surfaced these three points in the Claude Academy example "Understand and extend an inherited spreadsheet."